**We switched off Server-side Auto mode checks across our Claude Desktop fleet. Which machine should I use to test whether our gateway handles the provider's review?**

The test needs a device where **Server-side Auto mode checks** (the `inferenceGatewayAutoModeServerChecks` key) is on, since that setting makes sessions ask the model provider behind your LLM gateway to review Auto mode actions. It's on by default in current versions of Claude Desktop. Because yours is off, turn it on for a single test device. Choose one that isn't signed in to an Enterprise Admin Console organization, because the console has no way to limit this setting to a group. If you configure devices with a profile or a bootstrap server, edit only that device's profile or the response for its user.